**Q: I'm writing a strict enum for the account kind on the Compliance API's Verification Portal link and unlink events. It's just AWS or Google Cloud, right?**

There are four values today, not two, and the list isn't closed. Both `verification_portal_account_linked` and `verification_portal_account_unlinked`, returned by `GET /v1/compliance/activities`, carry an `account_type` that can be:

- `"aws_account"`
- `"google_cloud_project"`
- `"unspecified"`
- `"user_profile"`

More values may be added over time, so a parser that rejects anything outside those four could fail on a future activity. Give your enum a fallback case for unrecognized strings. The `account_type` field tells you what kind of account was linked or unlinked, while the `account_id` next to it holds the AWS account ID, Google Cloud project number or user profile ID.